**Can a 600-token prompt be cached?**

On Claude Sonnet 5 it can't, because 600 tokens is under that model's 1,024-token floor. On Claude Opus 5.6 it can, with your code left as it is. Applications coming from Claude Opus 4.1, 4.5, 4.6, 4.7 or 4.8 likewise meet a lower floor than they had. The figure that decides this is the minimum cacheable prompt for prompt caching, set at 512 tokens for Claude Opus 5.6.